**First step in upgrading a beta Claude Code workflow**

An older GitHub workflow that runs Claude Code may still be pinned to the action's beta release, which shows in the suffix at the end of its `uses` line. Bringing it up to date begins with that suffix: where it reads `@beta`, write `@v1`. The version change is only step one of four, because the beta inputs of the Claude Code GitHub Action also need updating.

```yaml
- uses: anthropics/claude-code-action@v1
```